An unchanged fingerprint after rerunning setup means the certificate authority (CA) replacement for a Claude Enterprise MCP tunnel isn't done. In the procedure for a setup-created CA, the response is to leave everything unrevoked, recheck the procedure's conditions, and resume from **Delete the stored CA**. A fingerprint that differs from the recorded one lets you proceed to a tool-call test, but first all old pods must be gone on Helm, and on Docker Compose every added host must hold the new server certificate. This comparison makes up the **Check the new CA** step.